Exam season is pushing a flashcard generator against its request limits. The developer opens the Bedrock Console to look into the quota, forgetting that the app calls Claude Platform on AWS, a separate offering with a different operator.

On Claude Platform on AWS, rate limits and quotas are managed by Anthropic. The console to use is the Claude Console at `platform.claude.com`, entered through the AWS Console, and charges come through AWS Marketplace. Anthropic is the inference data processor.

Each of those points is different for Claude in Amazon Bedrock, whether `bedrock-mantle` or `bedrock-runtime`. AWS manages the limits and quotas, the Bedrock Console is the place to work, usage is billed as a native AWS service, and AWS processes the inference data. For the flashcard app, limit questions are Anthropic's, and the spending is an AWS Marketplace charge.